**I'm letting an agent help with my Zoom integration, and I want it to follow Zoom's own steps for pulling SDK logs. My guess is that a single guide covers everything, and that the agent should just give up if the link is dead. Have I got that right?**

No on both counts. The SDK logs and troubleshooting reference in the partner-built Zoom plugin for Claude links two official Zoom guides, one per SDK:

- Video SDK: https://developers.zoom.us/blog/vsdk-log-retrieval-instructions/
- Meeting SDK: https://developers.zoom.us/blog/msdk-log-retrieval-instructions/

A dead link has a fallback, too. In a note addressed to LLMs and agents, the reference says that when those URLs return 404 or have moved, the agent should run a web search for "zoom sdk log retrieval instructions" to locate the current documentation.